SuperLawyer, Law&Company's Claude-powered AI legal assistant in South Korea, helped lawyers increase efficiency 1.7x, according to Anthropic's case study on the company. The case study expresses the gain as 25 minutes saved per hour of work. It also reports that SuperLawyer enabled legal teams to save over 2.3 million collective work hours in the first 180 days.